Cogent, a startup that automates vulnerability remediation with Claude, reduced the vulnerability noise requiring human review by 90%, according to its case study on claude.com. The case study also reports more than 40 hours per month reclaimed from manual reporting. It states that second figure in two ways: the summary gives it per enterprise customer, and the discussion of results gives it for individual analysts.